**The three principles of Zero Trust**

Zero Trust is a security framework that takes the place of perimeter-based security. Anthropic's guide on Zero Trust for AI agents states its premise as "trust nothing, verify everything, assume breach has already occurred," and describes three principles that define it.

*Never trust and always verify.* Authentication and authorization apply to every access request, wherever it originates. A request sent from inside the corporate network is examined as closely as one that arrives from an external IP address.

*Assume breach.* Systems are designed with the expectation that compromise will happen. The emphasis falls on limiting the damage an attacker can cause rather than on preventing intrusion. In practice, the principle asks designers to segment by identity, to implement fine-grained access controls, and to make sure that compromising one system doesn't grant access to others.

*Least privilege.* Each identity receives only the minimum access necessary for a specific task. The guide illustrates this with a database administrator, who doesn't need access to the email server. Constraining what every identity can access contains the blast radius of any single compromise, meaning the extent of what an attacker can reach from that one foothold.

The second and third principles are both concerned with containment. Assume breach sets the goal of limiting what a successful attacker can do, and least privilege narrows the access that any one compromised identity carries. The first principle governs each request for access, whatever its origin.